**The input and output contract of a Claude Code hook**

A hook is a script or prompt that Claude Code executes in response to an event. According to the hook-development skill in Anthropic's plugin-dev toolkit, hooks receive JSON input and report back through JSON output and exit codes.

*Input.* All hooks receive JSON via stdin, carrying five common fields. The `permission_mode` value is either "ask" or "allow".

```json
{
  "session_id": "abc123",
  "transcript_path": "/path/to/transcript.txt",
  "cwd": "/current/working/dir",
  "permission_mode": "ask|allow",
  "hook_event_name": "PreToolUse"
}
```

Further fields depend on the event. PreToolUse and PostToolUse supply `tool_name`, `tool_input`, and `tool_result`. UserPromptSubmit supplies `user_prompt`, while Stop and SubagentStop supply `reason`. A prompt-based hook, which relies on an LLM's judgment, reads such fields through variables like `$TOOL_INPUT`, `$TOOL_RESULT`, and `$USER_PROMPT`.

*Output.* The standard output shape, shared by all hooks, has three fields:

```json
{
  "continue": true,
  "suppressOutput": false,
  "systemMessage": "Message for Claude"
}
```

Setting `continue` to false halts processing, and its default is true. The `suppressOutput` field hides output from the transcript and defaults to false. Whatever is placed in `systemMessage` is shown to Claude.

*Exit codes.* Three cases are defined. Code `0` means success, and stdout appears in the transcript. Code `2` signals a blocking error, in which case stderr is fed back to Claude. Any other code counts as a non-blocking error. The stream matters as much as the number: stdout is the channel on success, and stderr is the channel on a blocking error.